A grant writer at a small charity has read the same twelve-page application so many times that missing commas and doubled words no longer stand out, and no colleague is free to read it. Claude for Word can be asked to proofread. It is the add-in that brings Claude into Microsoft Word, generally available on Pro, Max, Team, and Enterprise plans.

With the application open and the add-in signed in, the writer enters: "Proofread for spelling, grammar, and punctuation." In tracked changes mode, each correction lands as a revision to accept or reject in Word's native review pane, and the writer should review each one before accepting it. If the application is a legacy `.doc` file, it has to be saved as `.docx` first, because the add-in doesn't run on `.doc` files.